**Sign-ins in Cowork's built-in browser**

Cowork's built-in browser, which Claude uses for the web part of a task in the Claude desktop app, shares the user's sign-ins across Cowork sessions. Anthropic's changelog states the result directly: "Your sign-ins are shared across Cowork sessions, so you log in once." A sign-in made during one Cowork session is therefore available in other Cowork sessions.